**Measuring Claude Code activity across an organization**

An organization whose developers use Claude Code can read their activity through the Claude API. The beta endpoint Get Claude Code Usage Report, `GET /v1/organizations/usage_report/claude_code`, returns usage metrics aggregated by day. It is meant for analyzing developer productivity and for building custom dashboards.

The unit of the report is one UTC day. The caller names that day in the required query parameter `starting_at`, written as YYYY-MM-DD. Although the name suggests the beginning of a range, the endpoint returns metrics for that single day only. Every record repeats the day in its `date` field as an RFC 3339 timestamp at midnight UTC, for example `2025-08-08T00:00:00Z`. Two further fields place the record in context: `organization_id` is the organization that owns the usage, and `terminal_type` is the kind of terminal or environment in which Claude Code ran.

Who did the work is recorded in `actor`, which takes one of two shapes. A person appears with `type: "user_actor"` and an `email_address`. An API key appears with `type: "api_actor"` and an `api_key_name`.

What the actor produced is recorded in `core_metrics`. The number of distinct sessions that the actor started is `num_sessions`. The fields `commits_by_claude_code` and `pull_requests_by_claude_code` count the git commits and pull requests created through Claude Code's own commit and PR functionality. Code changes are in `lines_of_code`, where `added` and `removed` are totals across all files that Claude Code changed. A record with 15 sessions, 8 commits, 2 pull requests, 342 lines added and 128 removed describes one actor's Claude Code work on the day given in `date`.